# Pull request description: custom preview bookkeeping for the agent panel (Python SDK)

**Summary.** This change accumulates Claude Managed Agents event deltas (beta live previews of agent text) in our own map.

**Why not the helper?** Each SDK that supports event deltas ships an accumulator helper that tracks `index` (`Index` in C# and Go), and it would serve for plain display. We want to count fragments per content block, which is custom bookkeeping. The manual pattern fits that, works in any language, and is applied to the generated event types.

```python
previews: dict[tuple[str, int], str] = {}
fragments: dict[tuple[str, int], int] = {}

with client.beta.sessions.events.stream(
    session.id, event_deltas=["agent.message"]
) as stream:
    for event in stream:
        match event.type:
            case "event_delta":
                key = (event.event_id, event.delta.index)
                previews[key] = previews.get(key, "") + event.delta.content.text
                fragments[key] = fragments.get(key, 0) + 1
                show_preview(key, previews[key])
            case "agent.message":
                for key in [k for k in previews if k[0] == event.id]:
                    del previews[key]
                show_final(event)
            case "span.model_request_end":
                close_previews(list(previews))
                previews.clear()
```

`show_preview`, `show_final`, and `close_previews` are our UI functions.

**For reviewers:**

- The key pairs the message (`event_id`) with the content block (`delta.index`). `previews.get(key, "")` lets the first delta for a block create its entry.
- The buffered `agent.message` replaces the preview outright. Deltas might be shed under load, so our string is guaranteed only to be a prefix of `content[index].text`, not all of it.
- The last branch is not dead code. After an error or interruption the buffered message might never arrive, while `span.model_request_end` still does, and no deltas follow for whatever remains open.